**I assumed Claude Science could query PubMed and UniProt from Cowork out of the box. What am I missing?**

Access to research sites in Cowork needs two changes from an organization Owner. First, the Owner enables **Allow network egress** under **Organization settings > Capabilities**. Then, under **Organization settings > Claude Science**, the Owner picks PubMed, UniProt, or other sites from **Science sites**. Those sites become part of the organization's allowed domains, which means Claude can send data to them, and some of them can pass that data along to others. The steps apply to organizations that use Claude Science (beta) in Cowork, either because they have zero data retention for Claude Code or because they keep **Chat and Cowork unified** off.